**Changing how many findings a Claude Code review reports**

To see only a handful of findings from `/code-review`, or more than the usual limit allows, Claude Code gained an option in version 2.1.288, released October 2, 2026. A value set once carries over to later reviews, and passing `default` ends that reuse. The option accepts a count or `all`, and its name is `--max-findings`.

```
/code-review --max-findings 5
```